# Exercises with solutions: turning off thinking on Claude models

**Exercise 1.** Predict the Claude API's response to a request containing these fields.

```json
{
  "model": "claude-sonnet-5-5",
  "thinking": {"type": "disabled"}
}
```

*Solution.* Claude Sonnet 5.5 refuses `disabled` with a 400 error that names the replacement:

```text
To turn thinking off on this model, send "thinking": {"type": "between_tools"} instead of {"type": "disabled"}. The model does not think before responding. The short updates it writes between tool calls come back as thinking blocks.
```

The corrected request uses `{"type": "between_tools"}` with effort no higher than `high`.

**Exercise 2.** After that correction, the developer adds "never reason before replying" to the prompt. Is this wise?

*Solution.* It isn't. Telling the model not to think makes internal tags such as `<thinking>` more likely to show in the text, both for Claude Sonnet 5.5 with `"between_tools"` and for Claude Opus 5 with thinking off. Remove the instruction if thinking must stay off. When Claude Opus 5 emits tags or tool calls as text, the first remedy is adaptive thinking at a lower effort level.

**Exercise 3.** Write an allowlist of the model IDs that support turning off thinking, and state the feature's zero data retention (ZDR) status.

*Solution.* Ten IDs qualify:

```json
[
  "claude-haiku-4-5-20251001",
  "claude-haiku-5-5",
  "claude-sonnet-4-6",
  "claude-sonnet-5",
  "claude-sonnet-5-5",
  "claude-opus-4-5-20251101",
  "claude-opus-4-6",
  "claude-opus-4-7",
  "claude-opus-4-8",
  "claude-opus-5"
]
```

The feature is ZDR eligible, although restrictions apply to Covered Models.